Two scripts at a regional utility, one for outage reports and one for billing questions, post to the same agent under different AWS roles. The platform lead has had each script prefix its messages with its own name so that he can tell them apart when debugging.

The reply already identifies the sender. In an example response from the beta Send Events endpoint for Managed Agents sessions on Amazon Bedrock (`POST /anthropic/v1/sessions/{session_id}/events`), the returned `user.message` event includes a `sent_by` object pointing to an AWS IAM role:

```json
"sent_by": {
  "arn": "arn:aws:iam::111122223333:role/ExampleRole",
  "role_id": "AROAEXAMPLEID",
  "type": "role_actor"
}
```

Here `type` is `role_actor`, `arn` gives the role's ARN, and `role_id` gives its ID. He can have each script read `sent_by` from the entries in the response's `data` array, log `arn` or `role_id`, and leave the message text unaltered.